**Q: Does zero data retention apply to Claude artifacts installed as apps?**

It does not. When Anthropic announced the beta on November 24, 2026, it stated that installed apps aren't covered by zero data retention. The exclusion concerns Claude artifacts that a user installs as desktop apps by selecting Install as app in the artifact's menu in Claude Desktop on Mac or Windows, each with its own icon and window. A different limit in the same announcement blocks installation entirely: organizations with HIPAA-ready configurations or hybrid deployments can't install artifacts as apps.